Users of a community garden's photo sorter sometimes see Claude's reply stop halfway, announcing a step that never happens. The app ran one shell command, sent back the output and displayed whatever came next. With the Claude API's bash tool (`bash_20250124`) on a current model such as `claude-opus-5-6`, the reply to a `tool_result`, the block that carries command output, can go two ways. Claude either requests another command in the same session or completes its answer.

The response's `stop_reason` field tells the cases apart. While it equals `tool_use`, the app has work to do: run each requested command in the same bash session, return the results in a `user` message that continues the conversation, and check the field again. The cycle repeats until `stop_reason` holds something else, and only then does the sorter stop running commands.